`../../shared/voice-profile.md` is the relative path that a skill's SKILL.md file uses to reference the shared voice profile in Anthropic's Small Business plugin. The profile describes the business owner's writing voice, and the file itself sits at `small-business/shared/voice-profile.md` in the knowledge-work-plugins GitHub repository. The reference is written like this:

```
../../shared/voice-profile.md
```